An associate dean weighing whether the school's clinics should adopt an AI tool asks what protections come with each piece of output. According to the README of Claude for Law School Clinics, every output from every skill in the plugin includes four built-in safeguards. The first is an AI-assisted label stating that the work requires student analysis and attorney review. The second is confidence indicators, written as `[UNCERTAIN: ...]` where the skill is genuinely unsure, in place of guessing. The third is verification prompts that name specific things to fact-check before relying on the output. The fourth is ethical reminders calibrated to the task. The README says these are designed to reinforce the clinical education model: the student does the thinking, and the plugin does the heavy lifting around it.